Imagine a company that wants Claude Code to respect its brand guidelines and to use its preferred fonts and colors during web design work. These are team standards, not one developer's taste, so they should be written as project skills, the kind shared through the repository. Their location is the `.claude/skills` directory at the root of the repo.